**`assessment["violation"]` decides which other fields are read**

`assessment["violation"]` is the first value that Anthropic's Python moderation code reads from Claude's reply, where `assessment` is the JSON verdict returned through the Claude API after parsing. That Boolean gates the remaining lookups. When it is true, the code fetches the categories with `assessment.get("categories", [])` and the reason with `assessment.get("explanation")`. When it is false, the categories become an empty list and the explanation becomes `None`.

```python
contains_violation = assessment["violation"]

violated_categories = assessment.get("categories", []) if contains_violation else []
explanation = assessment.get("explanation") if contains_violation else None

return contains_violation, violated_categories, explanation
```